A maintainer whose MCP (Model Context Protocol) client already supports Roots or Sampling, or whose server already supports Logging, should keep advertising that support even though the features are deprecated. A server that sends log messages, for instance, SHOULD go on declaring `ServerCapabilities.logging`. This follows from the capability negotiation rules in SEP-2577, the Final proposal created 2026-04-14, which leave negotiation as it was for the whole deprecation period.